**Q: Do my custom `Select` keys carry over to the file list in Claude Code's older diff viewer? Can I override one only there?**

Yes to both. This is the earlier viewer that `/diff` opens outside fullscreen rendering once `cc-plugin-diff` is disabled in `/plugin`. Its file list responds to the Select actions through their default keys and your `Select` bindings: `select:previous` and `select:next` move between files, and `Enter` opens the selected file's diff through `select:accept`.

To change a key for the file list alone, bind the Select action in a `DiffDialog` block of `~/.claude/keybindings.json`:

```json
{
  "bindings": [
    {
      "context": "DiffDialog",
      "bindings": {
        "o": "select:accept"
      }
    }
  ]
}
```

Before v2.1.283, this list ignored `Select` bindings.